**The Compliance API `order` parameter in Claude for Government**

The `order` parameter of the Claude for Government Compliance API sets the sequence in which events are returned. The API ignored it until release 2026.11.19.1, which began honoring it and was marked as a breaking change. From that release, a request with `order=asc` returned events oldest first, and `after_id` paged toward newer events. The two accepted values were `asc` and `desc`, and anything else produced a `400`. A script that had been sending a different value without effect started to get that error.